Someone on a solar-panel layout team has drafted a helper function that converts the old reasoning allowance into a setting for Claude Sonnet 5.6: under one threshold pick the low setting, above another pick the high one. The thresholds are guesses.

No formula can supply them. Claude Sonnet 5.6 rejects thinking budgets (`budget_tokens`) with a 400 error and uses adaptive thinking with an effort level instead, and there is no fixed mapping from a budget to a level. The right level is found by testing two or three of them, with `medium` as the starting point.

The team can delete the helper, run sample roof layouts with `thinking={"type": "adaptive"}` and `output_config={"effort": "medium"}` in the Python SDK, then repeat with one or two of `"low"`, `"high"`, `"xhigh"` or `"max"` and compare the results.